**I need a full map of what an unauthenticated attacker can touch, including code we can't turn off. Which stage of the Claude Security plugin's attack-surface-analysis pipeline produces that?**

Stage 2 does. Stage 1, Default Attack Surface Reduction, gates what the default configuration reaches, meaning it patches unused code out of an attacker's reach, but it does not produce the reachability inventory. That inventory is stage 2's job: a configuration-independent map of the code reachable pre-authentication, 0-click (with no victim action), or before a required protocol state transition. The map includes code that is used, intended and cannot be gated, which is the category you describe.